**Issue a server certificate from the new CA** is the step to repeat when `openssl verify` doesn't print `OK` while you replace your own certificate authority (CA) on a Claude Enterprise MCP tunnel. Revoke nothing in the meantime, and correct any setup error before trying again. On Helm the step includes recording the old Secret's name from `certificates.caSecret`. Skip that part on a repeat, so that the name already in your records is preserved.